**Workshop handout: setting up a session on Claude thinking across tool calls**

This handout is for facilitators teaching Anthropic's inventory agent tutorial, in which a Python SDK agent answers stock questions and reasons between tool calls. Attendees need the SDK for their language and a Claude API credential.

**The data lives in the script.** The only tool, `get_record`, runs in the attendee's own code against this dictionary of made-up records:

```python
RECORDS = {
    "MUG-7": "stock: 140, weekly sales: 45, supplier: SUP-2",
    "MUG-9": "stock: 300, weekly sales: 30, supplier: SUP-2",
    "SUP-2": "lead time: 4 weeks, minimum order: 200 units",
}
```

For each `tool_use` block, the result content is `RECORDS.get(str(block.input["id"]), "Not found")`. An ID outside the dictionary therefore yields the text "Not found" as the tool result.

**Attendees will ask about models.** In addition to several 4.x models, the tutorial supports claude-haiku-5-5, claude-sonnet-5, claude-sonnet-5-5, claude-sonnet-5-6, claude-opus-5, claude-opus-5-5, claude-opus-5-6, claude-mythos-preview, claude-mythos-5, claude-mythos-5-1, claude-mythos-5-2, claude-fable-5, claude-fable-5-1 and claude-fable-5-2.

**They will also ask about their cloud.** Thinking across tool calls has stable status. It is stable on Microsoft Foundry, on both the Google managed and Anthropic managed forms of Claude Models on Google Cloud, on Amazon Bedrock and Amazon Bedrock (bedrock-runtime), on Claude Platform on AWS, and on the Claude API itself.

**If data retention comes up,** the accurate statement has two halves. The feature is eligible for ZDR, short for zero data retention, and Covered Models are subject to restrictions.